After locking down a digital signage agent, its developer considers the job finished. The agent runs on the Claude API with async tools, and its publish function accepts only approved campaigns and screens from a list the company keeps. Then an advertiser's email nudges Claude into publishing an approved campaign a week early, on a different listed screen.

Tool output can't get past the checks in the application's own code, but it can change which approved step or listed value Claude uses and when. Three practices help. Treat all tool output as untrusted and keep it in `tool_result` blocks. Have code say where third-party text came from. Escape angle brackets in that text, replacing `<` with `&lt;` and `>` with `&gt;`, except in text that Claude must see exactly. These practices lower the risk but don't remove it.